**How to get Salesforce in Claude to a sales team**

Salesforce in Claude is a Claude plugin for sellers. Anthropic announced its beta in the Claude changelog on September 15, 2026. These steps follow the conditions and setup described in that announcement.

1. **Check the Claude plan.** The beta runs on every paid Claude plan. The organization needs to be on one of them.

2. **Go through Salesforce's beta sign-up.** A paid plan is not sufficient by itself. Access is for organizations that Salesforce approves through its beta sign-up, so the organization needs that approval as well.

3. **Connect Salesforce.** This step belongs to admins. They make the Salesforce connection once, and it is made for the organization as a whole.

4. **Choose the groups.** Admins also decide which groups receive the plugin. An organization could, for example, give it to one sales group and leave other groups without it.

5. **Tell sellers what to expect on changes.** With the plugin's default behavior, Claude asks the seller to approve each change before that change is written. Sellers in the chosen groups should expect an approval request for every change.

Three parties therefore have a say. Salesforce approves organizations for the beta, admins connect Salesforce and pick the groups, and by default the individual seller approves each change.